The platform team at a drone-mapping company wants its image-stitching agents to run on a server that it operates itself. An engineer looks for a sign-up button and doesn't know whom to ask.

Self-hosted Claude Managed Agents is the fitting product, and access is granted by request. The way to ask is to contact the company's Anthropic account team.

A request may not be needed, though. Access can already belong to a Claude Console organization, and the engineer may be a member of one that has it. In that case he signs in to the Claude Console at https://platform.claude.com and switches to that organization. If none of his organizations has access, the account team is the next contact.